Marcus heads operations at a regional garden supplier and wants his product owner, a former buyer who has never written code, to get specifications drafted by AI. He assumes this means assigning a developer to help her and setting up servers first.

The requirements and design play in Claude Academy's AI-native SDLC playbook asks for less than that. In this play, Claude turns an approved statement of intent into a requirements and design spec. Two things must exist beforehand. One is the intent.md file, which records what is being asked for. The other is the organization's brand, security, compliance and UX policies written as skills, which Claude applies as constraints on the spec.

On the infrastructure side, the only requirement is a product owner with Claude access. No engineering skill is required, so Marcus's product owner can run the session herself.